**Many requests, verifiable results: start at the bottom of the ladder**

Two conditions together point to the least expensive tier on Claude Platform: the request volume is high, and you have a way to check what comes back. Ranked downward by cost and capability, the newest models Anthropic measured are Claude Fable 5.2 (the frontier model), Claude Opus 5.5, Claude Sonnet 5.5 and Claude Haiku 5.5. For such work, the last of these, Claude Haiku 5.5, gets the first trial.